A print shop network ships sample templates inside its design-helper plugin as `templates.zip`, next to a packaged MCP server. The build also links to a shared fonts folder with a symlink. The upload is refused with `400`.

The Claude Enterprise Plugins API accepts, for both new plugins and new versions, either one archive or a set of individual files. An archive is a ZIP file whose name ends in `.zip` or `.plugin`, and it may wrap its contents in one top-level folder. Compression must be DEFLATE or STORE, and the archive can be neither encrypted nor contain symbolic links.

Two things have to change. The templates must be unpacked, because an upload cannot contain a file whose name ends in `.zip`, and the symlink must give way to real copies. The packaged MCP server stays, since `.mcpb` and `.dxt` files are allowed.